**Q: My recollection is that version 3 of the GPL was written partly against locked-down gadgets and against patents. Does its preamble actually say so?**

It does. The preamble of the GNU General Public License version 3 describes devices designed to deny users access to install or run modified versions of their software, although the manufacturer can do so. The Free Software Foundation writes that this pattern occurs in products for individuals to use and that it designed this version to prohibit the practice for those products, adding that it stands ready to extend the provision to other domains in future versions if needed. On patents, the preamble says the GPL assures that they cannot be used to render the program non-free. The third-party notices of anthropics/skills reproduce this text for FFmpeg 7.0.2.